The ModelMancer plugin, found in the Claude marketplace, lists one item under the heading "What's included." That item is named `register.ts`, and it is labeled as a hook. No other component appears in the list. ModelMancer is the plugin whose listing says it picks the right Claude model and effort for every task and helper agent.